Projecting a full year's profit from one quarter can be done by multiplying first-quarter net profit by 4, though the result is only rough, since income may be seasonal. The starting figure is year-to-date net ordinary income: gross income less operating expenses, as reported on the QuickBooks P&L (profit and loss report). USD 35,500 for Q1 thus becomes USD 142,000 annualized. This method, along with both caveats, appears in the quarterly estimate example of the tax-season-organizer skill, one of the skills in Anthropic's Small Business plugin.